# Pre-release checklist for a tool that fetches plugin archives

Go through these items before shipping any tool that downloads plugin version files from the Plugins API (Claude Enterprise, Enterprise Admin API key, scope `read:plugins`). A version is an immutable snapshot of a plugin's files, and its archive is a `.zip`.

- [ ] **Output paths include both IDs.** The name in `Content-Disposition` comes from the plugin's name and can repeat. With the Python SDK:

  ```python
  with client.organization.plugins.versions.with_streaming_response.download(
      version_id,
      plugin_id=plugin_id,
  ) as response:
      response.stream_to_file(f"{plugin_id}_{version_id}.zip")
  ```

- [ ] **Success means the zip opens.** Status `200` can accompany a partial file, and the response gives no archive size. The tool opens each file after saving it.
- [ ] **Held versions are skipped.** Files in a version are fixed, while every download is charged against the limit on read requests. One good copy per version is enough.
- [ ] **Discovery has a trigger.** When a plugin shows a `served_version_id` or `latest_version_id` that the tool has not met, it lists that plugin's versions and fetches the ones it lacks.
- [ ] **Operators know what the Activity Feed may show.** Fetching a member-owned plugin's archive can create a `claude_plugin_archive_accessed` event on the Compliance API Activity Feed, and a repeated fetch can create another. The event holds IDs for the key (as `api_actor`), plugin, marketplace, version and owning member, and it holds no names.
- [ ] **The feed is not used as the tool's download log.** Files arrive even when no event is written, and organization-owned plugins' downloads are left out of the feed. A tool that needs a full history of its own downloads keeps that history itself.